**Before I issue an Admin API key for Claude project tagging, how far does it reach compared with a regular claude.ai user?**

Further. In claude.ai, only people who can edit a project can set its tags. An Admin API key with the project tag scopes reads and sets tags on projects across its organization, private projects included. The exception is projects that return a `404` error.

Limiting the key to `write:project_tags` doesn't hide existing tags. Each request that sets or removes tags returns all of the project's tags, so a key with only that scope still sees them. These rules apply to the project tag endpoints, which are in beta.